# Coded and uncoded errors in the project tags Admin API

Failures from the Claude Admin API for project tags (in beta, header `ce-project-tags-2026-10-09`) come in two kinds: those that carry a machine-readable code and those that don't. Both use the standard error shape, which has a top-level `type` of `error`, an `error` object holding `type` and `message`, and a `request_id`.

A coded error adds `error.details.error_code`:

```json
{
  "type": "error",
  "error": {
    "type": "invalid_request_error",
    "message": "tags: every key must name a tag key defined in claude.ai's settings",
    "details": {
      "error_code": "unknown_tag_key"
    }
  },
  "request_id": "req_018EeWyXxfu5pfWkrYcMdjWG"
}
```

Many `400` and `403` responses look like this. Most other errors, including `404`, omit the `details` object.

The absence of a code is itself evidence, and it changes what a status means.

For `403`, the code `ip_not_in_allowed_range` says that the request was sent from outside the organization's IP allowlist, and the remedy is an allowed address. A `403` without a code points elsewhere: the Admin API key doesn't have the scope that the request needs.

For `400`, an uncoded response suggests a problem with the form or size of the request. The body or a query parameter may be malformed. The request may exceed the limit on tag keys in one request, or the limit on tags on a project. The ID may also be at fault, because an ID that lacks a prefix the endpoint expects is rejected this way. The ID shown in a classic project's URL is an example, and pasting it into a request yields an uncoded `400`.